**Will the SDK reject `data:` or `view-source:` addresses?**

It won't. A `data:`, `view-source:`, `file:` or `javascript:` URL gets no scheme check from Anthropic's Python or TypeScript SDK when Claude uses the browser toolset, which is in beta. Decide which schemes you intend to open, usually just `http` and `https`, and refuse all the rest. The component that must do the refusing is your driver, the code you supply to run the browser.